**Comparison: Web OAuth, In-Client OAuth and the context header in Zoom Apps**

A Zoom App runs its frontend inside the Zoom client's embedded browser and keeps a backend server of its own. The Zoom plugin in Anthropic's knowledge-work-plugins repository describes two OAuth flows for these apps and one header that identifies the user.

*Web OAuth* belongs to the initial install. It begins with "Add" in the Marketplace and takes the browser to `https://zoom.us/oauth/authorize` with `client_id` and `code_challenge` parameters. Once the user clicks "Allow", the authorization code arrives as `?code=...` on the app's redirect URI, and the backend trades it, along with the `code_verifier`, for an access token. The backend must then obtain a deeplink from `/v2/zoomapp/deeplink` using that token and redirect the user there. Zoom opens, loads the frontend URL, and the app is ready after `zoomSdk.config({...})`.

*In-Client OAuth* belongs to later opens. The frontend is already loaded in Zoom, calls `zoomSdk.config({...})`, and then calls `zoomSdk.authorize({ codeChallenge, state })`. Approval happens in a Zoom popup with no browser redirect. The code reaches the frontend through the `onAuthorized` event, and the frontend passes it to the backend. The last step matches the web flow: the backend exchanges the code plus the `code_verifier` for tokens.

*The `X-Zoom-App-Context` header* involves no OAuth. Zoom sends this encrypted HTTP header when it loads the frontend, and the backend can identify the user from it. Decrypted, it holds `uid` (the Zoom user ID), `mid` (the meeting ID, if the user is in a meeting), `aud` (the app's client ID), `iss` (the issuer, `marketplace.zoom.us`) and `ts` (a timestamp).